Amara coordinates volunteers at a food bank. The pickup schedule is changing, and she cannot decide whether to send the news one way to all subscribers or raise it in the chat where volunteers can reply. She is also unsure whom the message is really for.

That planning step is the job of `telegram-channel-group-post-brief`, a skill in the Telegram Posts Skills - Automations.app plugin on the Claude marketplace. It plans or revises a Telegram message brief, meaning the plan behind a message. The skill chooses between a channel broadcast and a group discussion, which is the decision Amara is stuck on. It also settles on one audience, a purpose, a message format, and an appropriate participation or reading action, so the brief states whether volunteers are meant to take part or simply read. If Amara already has a brief, the skill can revise it.